**Showing how each tool server is set up**

Priya is building a settings panel for an internal assistant on the TypeScript Agent SDK. The panel should show how every connected tool server is configured. She wrote her own type with two shapes, and it fails as soon as a third kind of server appears.

The SDK already defines the type she needs. `McpServerStatusConfig` is the configuration of an MCP (Model Context Protocol) server as `mcpServerStatus()` reports it, and it is the union of all MCP server transport types:

```typescript
type McpServerStatusConfig =
  | McpStdioServerConfig
  | McpSSEServerConfig
  | McpHttpServerConfig
  | McpSdkServerConfig
  | McpClaudeAIProxyServerConfig;
```

The value arrives in the optional `config` field of `McpServerStatus`, the status record for a server. Priya's panel therefore has five shapes to handle, plus the case where `config` is missing. The `McpServerConfig` type gives the details of each transport.